`%pip install -q anthropic python-dotenv ipykernel` is the direct install command in the Claude Cookbook notebook "Memory & context management with Claude Sonnet 4.6", published May 22, 2025. Run in a notebook cell, it adds the three Python packages by name: `anthropic`, `python-dotenv` and `ipykernel`. The same cell carries a second option, commented out, that installs from a requirements file instead.

```python
# Option 1: From requirements.txt
# %pip install -q -r requirements.txt
# Option 2: Direct install
%pip install -q anthropic python-dotenv ipykernel
```